**The opening lines of the advisor timing block**

The timing block Anthropic suggests for coding executors begins by describing the Claude API's beta advisor tool (`advisor_20260301`) to the executor model. It presents `advisor` as backed by a stronger reviewer, called without parameters, and fed the conversation history automatically, including the task, tool calls and results.

```text
You have access to an `advisor` tool backed by a stronger reviewer model. It takes NO parameters — when you call advisor(), your entire conversation history is automatically forwarded. They see the task, every tool call you've made, every result you've seen.
```